**I've been assuming the Tray iPaaS plugin for Claude only helps draft a workflow, and that I'd still have to switch out of my editor to look up connectors, set up auth and test everything. Am I right about that?**

No, the plugin's listing in the Claude marketplace describes a wider scope. According to that listing, Tray iPaaS lets you "Research connectors, configure authentication, and test integrations without leaving your AI IDE." An AI IDE is the AI-assisted development environment you work in, so all three tasks you mention are presented as things you can do from there. One condition applies: the listing says the Tray iPaaS plugin is for Tray workspaces in the US region, so check your workspace's region first.